**Q: Why so strict about length and meeting times in speed-to-lead replies?**

A: Both rules in the speed-to-lead skill, part of Anthropic's Small Business plugin, come down to speed. Every reply to an inbound lead stays under 100 words because, in the skill's words, prospects "are contacting competitors in the same sitting."

The rule on times is that only real ones are offered, which means reading the business owner's calendar before proposing a slot. If an offered slot turns out to be taken, it costs a second exchange with the prospect at the exact moment speed mattered. A line such as "Thursday morning or Friday after 1" belongs in a reply only when the calendar shows those times open.